An engineering training manager must decide whether next year's effort should go to more tools or to teaching people. He also fields questions from mobile developers about whether automated migrations will ever reach their code.

Anthropic's case study on Spotify touches both. Spotify's team said the opportunity ahead was less about raw tooling and more about capability building: helping engineers learn to craft prompts that make AI a force multiplier in their workflow.

Two next steps were described as expectations and plans, not finished work. Deeper integration of Claude Code into Spotify's Continuous Integration infrastructure was expected to improve both success rates and code quality. Spotify also planned to extend its background coding agent, built on the Claude Agent SDK, to macOS and iOS codebases, aiming to accelerate client engineering velocity.